**Q: My guess is that raw video frames in the Zoom Video SDK need their own delegate, separate from the main event listener. Is that right?**

Yes. Raw video and raw share data are received by implementing `IZoomVideoSDKRawDataPipeDelegate`, a separate interface from the main `IZoomVideoSDKDelegate`. In the Video SDK Linux guide from the Zoom plugin for Claude, this delegate has two callbacks. `onRawDataFrameReceived` delivers each frame in YUV420 format as a `YUVRawDataI420*`, and `onRawDataStatusChanged` receives a `RawDataStatus` value that signals video turning on or off.

```cpp
class VideoDelegate : public IZoomVideoSDKRawDataPipeDelegate {
public:
    virtual void onRawDataFrameReceived(YUVRawDataI420* data) override {
        // Process YUV420 frame
    }

    virtual void onRawDataStatusChanged(RawDataStatus status) override {
        // Video on/off
    }
};
```

You pass the delegate to `subscribe` on a remote user's video pipe or share pipe.